# Leaving Claude Code work unattended: what to expect on each surface

Before leaving a job alone, check how its surface behaves. The behaviors below date from Claude Code 2.1.323, released November 12, 2026.

**If the job is a workflow in the desktop app's Code tab,** a usage limit does not end it. The release changed these workflows to pause at the limit and continue after it resets.

**If the job is a cloud scheduled task,** do not count on rewriting its plan with a hook. A `PostToolUse` hook from your own settings lost the ability to replace the plan in the result of `ExitPlanMode`.

**If the job is an Anthropic-hosted cloud session with `CLAUDE_AUTOCOMPACT_PCT_OVERRIDE` set,** the main conversation still honors the variable. Auto-memory extraction stopped following it, and so did `/btw` in some sessions.

**If the job is on a self-hosted runner,** plan for two outcomes. A session waiting inside a running tool at a connector's approval prompt or sign-in was changed to be released as paused at the idle or lifetime limit; answering late resumes it from a fresh clone. Separately, the exit code for an on-demand runner whose work order was superseded was reverted to 1, after 2.1.321 and 2.1.322 had made it 0.

**If the job uses split-pane agent teammates,** keep the team lead alive. Teammates began verifying that requests come from their lead, and a teammate that outlasts its lead gets its asks refused. Running `/clear` or `/resume` means re-sending plan approvals.